Reaching Claude from Java through a cloud platform takes two dependencies: the base Anthropic Java SDK, `anthropic-java`, and an add-on for the platform. Their versions have to match, so a project on `anthropic-java` 3.24.0 declares the add-on at 3.24.0 too. Pick the add-on that corresponds to the platform from these five: `anthropic-java-bedrock`, `anthropic-java-vertex`, `anthropic-java-foundry`, `anthropic-java-aws`, or the beta `anthropic-java-google-cloud`.